"Let's try our own encryption key for a sprint and drop it if it's a hassle," suggests a developer who is adding safeguards to a shipping-container maker's internal parts-lookup assistant on Claude Platform.

A trial run isn't possible here. In the setup of Enterprise Frontier Safeguards (EFS), which is in beta, attaching a customer-managed key is permanent. It has side effects as well: it turns off some features, and it can permanently turn on Access Transparency, which records Anthropic personnel access to the data that it covers.

The team isn't forced into the decision. Of the three choices to check while planning (getting access, attaching a customer-managed key, and using customer-owned storage), the key is the only optional one. The developer should review what changes with a key before asking an Organization Admin to attach one in the Claude Console.